Orchestration mode, as built in the Python example for the Claude API, is a session-level switch that grants standing consent for multiagent fan-out. While it is on, expect `claude-opus-5-6`, the model the example uses, to go through three steps. It scouts the task with a few bash commands. It then dispatches the Workflow tool, the example's tool for running subtasks as parallel subagents, without being prompted. Finally, it synthesizes the subagents' reports into one final answer.